A wedding planning app is two days from launch when its founder forwards a download link from an unknown blog: a folder said to make Claude build seating charts. He calls it low risk because it is "mostly text."

The folder is an Agent Skill, and one from an untrusted source should never be deployed without a full audit. A malicious Skill can direct Claude to execute arbitrary code, reach sensitive files, or send data externally. Installing it deserves the rigor given to installing software on a production system.

The developer therefore holds the folder back and works through the enterprise review checklist. She reads every file, runs scripts in a sandbox, and looks for adversarial instructions, network calls, hardcoded credentials and exfiltration patterns. She also lists each tool and command the Skill tells Claude to run and verifies the domains of any external URLs.